**A silent failure to watch for on Mac-hosted workers**

Waiting for an error event won't reveal this problem: a Claude Managed Agents session with memory stores attached remains idle, and no such event arrives. If the self-hosted worker runs on macOS, one cause in this beta feature is a failed work item, because the worker had no way to create the store's directory. Check whether the host has the macOS `/mnt/memory` setup.